The roadmap for a used-machinery listing cleaner says "dealers pay for all Claude usage by spring." Reviewing it, the lead developer flags two cases: a nightly job built on Message Batches, and one dealer whose Claude organization is billed through a cloud marketplace.

Linked billing, the beta feature that charges Claude API requests to a customer's own Claude organization, leaves both out. Some endpoints can't bill a customer, including Message Batches and Claude Managed Agents. Some customer organizations can't be billed this way, including those billed through AWS, Google Cloud, or Azure marketplaces and those with only a Claude subscription and no Claude API access of their own.

In either case, the way to serve the requests is to send them as developer-paid, with `bill_to` set to `self` or with no `billing_policy` field in the body. An organization that Anthropic has limited to billing customers lacks that option.